Some podcast episodes get published with half-written show notes. The hosting company's Rust worker marks a job complete as soon as its reading loop exits, and the logs show nothing unusual.

The worker uses a Claude Managed Agents session (beta). In the Rust SDK, the session's event stream can end, or `stream.try_next()` can fail, before the agent's turn is over. Leaving the loop therefore proves nothing. The status events are the signal to track:

```rust
use anthropic::types::beta::sessions::events::BetaManagedAgentsStreamSessionEvents as Event;

let mut finished = false;
while let Some(event) = stream.try_next().await? {
    match event {
        Event::SessionStatusIdle(idle) if idle.stop_reason.kind() != "requires_action" => {
            finished = true;
            break;
        }
        Event::SessionStatusTerminated(_) => {
            finished = true;
            break;
        }
        _ => {}
    }
}
```

If `finished` is false, or `?` returned an error, the worker should reopen the stream, read the event history and skip IDs it already handled. An idle event's `stop_details`, when present, reports an early stop such as a refusal.